# Escalation routing in the ip-legal plugin's cold-start interview

The ip-legal plugin in Anthropic's claude-for-legal GitHub repository builds a practice profile through its cold-start-interview skill. Part 5 of that interview, Escalation, is budgeted at 1-2 minutes and concerns what happens after a review turns up a real problem.

The skill tells Claude to ask two things about each of three kinds of finding: who gets the memo, and who decides.

A **clearance conflict** is a meaningful hit on a proposed trademark. The decision is whether to file, change the mark, or clear it with a consent agreement.

An **FTO blocker** comes from freedom-to-operate (FTO) work and is a patent that the product plausibly reads on. Here the interview asks which function decides: engineering, product, or the GC (general counsel).

**OSS copyleft** refers to a GPL-family open-source dependency in a product the company distributes. Someone has to choose between removing the dependency, open-sourcing the product, and re-architecting.

Claude is also told to ask how people escalate today, with Slack, email, a ticket and a standing meeting offered as examples, and what turnaround is realistic: same day, 24 hours, or end of week.

The answers do not get a heading of their own in the profile. The skill has Claude record them as escalation routing inside `## Enforcement posture`. Any skill that produces a clearance, FTO or OSS finding will use that routing.